**Question:** We keep Claude Compliance API `next_page` tokens in a fixed-width database column. Since that change, the local session list fails on resume with a 400. Could the column be the culprit?

**Answer:** It could, if the column cuts the token short. The two paginated endpoints for local sessions (sessions on users' machines), the list and the messages endpoint, return a 400 `invalid_request_error` for any `page` value that they can't decode:

```text
The page parameter is not a valid cursor for this request.
```

A token truncated or altered after storage triggers this response. So does one issued by a different endpoint or under a different parent organization. Store the whole token, then resend the unmodified `next_page` value from the previous response to the endpoint and session that issued it.